**My draft lists "improve user experience" as the success metric, and I suspect that's too vague. Am I being overly picky?**

You're right to doubt it. The write-spec skill in Anthropic's product-management plugin uses that exact phrase, "improve user experience", as its example of a vague metric. It says a spec's success metrics should be specific and measurable.

For a model of the alternative, the skill contrasts "50% adoption within 30 days" with "high adoption". The first has a number and a time window, so you can check whether it was met. The skill also advises defining the measurement method: what tool, what query and what time window.